The system-design skill in Anthropic's Engineering plugin (repository anthropics/knowledge-work-plugins) specifies what Claude should deliver: clear, structured design documents. Each is to include diagrams, which can be ASCII or described, along with explicit assumptions and trade-off analysis. The skill ends with one standing instruction to Claude: "Always identify what you'd revisit as the system grows."